**What to confirm before creating a Cloud KMS key for Claude**

Before anyone creates a Google Cloud KMS key for Claude Platform, Claude Enterprise, or Claude Models on Google Cloud (Anthropic managed), an administrator checks the state of the Anthropic organization. One item comes from Anthropic, namely its approval of the organization for Access Transparency. Another is an active Compliance API. The remaining item is that the feature itself, customer-managed encryption keys (CMEK), has been enabled for that organization.